Client-side compaction, edits to past messages, and regenerating `system` or `tools` between requests all have the same side effect on Claude Fable 5.2: every thinking block positioned after the changed content stops being valid. A later Messages API request that returns one of those blocks to `claude-fable-5-2` fails with a 400 error. To have the API remove the invalid block instead of raising that error, set `prefix_mismatch_behavior` to `"drop_block"`.